To locate Claude for M365 chat history and skills on a Windows PC, an administrator searches Office's WebView2 folder, `%LOCALAPPDATA%\Microsoft\Office\16.0\Wef\webview2`, from PowerShell:

```powershell
Get-ChildItem -Recurse -Depth 8 -Directory -Force "$env:LOCALAPPDATA\Microsoft\Office\16.0\Wef\webview2" |
  Where-Object Name -like 'https_pivot.claude.ai_0*'
```

The results show which format each store uses. A pair ending in `.indexeddb.leveldb` and `.indexeddb.blob` (the second keeps attachments) is the older format. One folder with no suffix, sitting in an `IndexedDB` folder, is the newer format, and its name is exactly `https_pivot.claude.ai_0`.